While wiring an agent to his meeting archive, an engineer sees two different results. A question about how people connect across several meetings gets answered, but a read of a derived annotation returns an explicit failure. He suspects a bug.

The Claude marketplace listing for Minutes Conversation Memory describes both behaviors. Cross-meeting relationship answers are rebuilt from bounded live policy-authorized snapshots, so they come from a limited, current view of what the access policy allows. Compatibility-only derived insight and annotation reads "still fail explicitly until their source provenance can be revalidated." Provenance here means where the derived material came from.

If the engineer's failing call is one of those compatibility-only reads, the failure is the documented behavior, and it continues until that provenance can be revalidated.